**Q: I run the Claude apps gateway and I remember the logs being noisy whenever Postgres went down or someone dropped their connection. Has that been toned down?**

Yes, in Claude Code 2.1.334, released December 1, 2026. That release improved Claude apps gateway logging in three ways:

- The gateway gave fewer warnings when Postgres or an upstream was down. The count was reduced, so such an outage can still produce warnings.
- It gave no warnings at all when a client disconnected before the reply started.
- The audit rows of some refused requests began to include the model.

Note the word "some" in the last item: the model was added for certain refused requests, so don't expect it in every refused request's audit row.